Setup instructions for a sailing-weather briefing service say only "use Claude through Google". A new contractor following them learns that the offering comes in two variants and stops, worried that picking the wrong one will cut off the model that writes the morning forecasts.

The offering is Claude Models on Google Cloud, and its two forms appear as separate platforms: Claude Models on Google Cloud (Anthropic managed) and Claude Models on Google Cloud (Google managed). The service sends prompts and reads replies, which is the job of the Messages API, the direct model prompting interface for Claude. Both forms list the Messages API as available for all models, so neither one narrows the model choice for these calls.

The contractor's fix is to ask the team which form the project uses, then write its full name, parenthesis included, into the instructions.